**Tool reference: the Livestorm plugin for Claude**

The Livestorm plugin appears in the Claude marketplace (claude.com/marketplace/plugins/livestorm) under the tagline "Manage and analyze your webinars from Claude". It is described as a way to handle Livestorm events, sessions and attendees directly from Claude. The listing names 24 tools in alphabetical order, and every name begins with the prefix `livestorm_`. Sorted by subject instead, they form three groups of eight.

**Events and sessions.** Four tools concern events and four concern sessions, with a create, a get, a list and a delete tool in each set:

```
livestorm_create_event
livestorm_get_event
livestorm_list_events
livestorm_delete_event
livestorm_create_event_session
livestorm_get_session
livestorm_list_event_sessions
livestorm_delete_session
```

**People, tags and chat.** This group holds bulk registration, tag assignment, five get or list tools for people, and one tool for chat messages:

```
livestorm_bulk_register_people
livestorm_assign_tag
livestorm_get_person
livestorm_list_people
livestorm_get_event_person
livestorm_list_event_people
livestorm_get_session_person
livestorm_list_chat_messages
```

**Users, organization, webhooks and jobs.** Three tools name users, one names the organization, two name webhooks and two name jobs:

```
livestorm_create_user
livestorm_delete_user
livestorm_get_current_user
livestorm_get_organization
livestorm_create_webhook
livestorm_delete_webhook
livestorm_get_job
livestorm_list_job_tasks
```

The session tools do not all follow one naming pattern. The create and list tools carry the word "event" (`livestorm_create_event_session`, `livestorm_list_event_sessions`), while the get and delete tools do not (`livestorm_get_session`, `livestorm_delete_session`). Across all 24 names, four begin with `livestorm_delete_`, and they apply to an event, a session, a user and a webhook. The four `livestorm_create_` tools cover the same four kinds of object.